**Where async tool and tool policy fields live (Go SDK)**

For a policy on a custom tool in Claude Managed Agents, the field is `permission_policy`. For async tools on a Managed Agents session or deployment, the field is `async_tools`. Async tool support also involves a `status` on tool results, the `wait_20261101` tool and the `capabilities.async_tools` entry. All of these names reached Go developers together on 2026-12-09, when version 2.20.0 of the Anthropic Go SDK was released.